**What has to be set up before domain claiming on Claude Enterprise? We've configured SSO already.**

Configured SSO isn't enough; single sign-on must be actively enforced. Domain claiming, which migrates personal Free, Pro, and Max accounts on your company domain into your Claude Enterprise workspace, needs all four of these in place first:

1. Organization creation is restricted on your verified domain.
2. Domain verification through DNS is complete.
3. SSO is enforced.
4. JIT provisioning or SCIM is enabled.

These requirements exist to keep people from being locked out of Claude during the migration. With SSO enforced and provisioning active, people on your domain have a path to sign in after their accounts move. Anyone missing from your identity provider still can't sign in until you add them.